A community choir's arranging tool transposes scores kept in a folder on the director's computer. Its developer wants to stop operating the sandbox by hand and needs to know what must exist in Claude Managed Agents (beta) before the first run.

Three pieces of setup are needed. First, create an environment with the networking and runtimes that the agent needs. Second, port the system prompt and tool selection into an agent definition. In Python:

```python
environment = client.beta.environments.create(
    name="choir-env",
    config={
        "type": "cloud",
        "networking": {"type": "limited", "allow_package_managers": True},
    },
)
agent = client.beta.agents.create(
    name="choir-arranger",
    model="claude-opus-5-6",
    system="You transpose choral scores.",
    tools=[{"type": "agent_toolset_20260401"}],
)
```

Third, deal with the scores. Built-in tools run inside the session sandbox instead of against the director's disk, so upload the files through the Files API and mount them as `resources` (C#, Go: `Resources`) on the session. The agent and environment are created once and reused across sessions.